Claude for PowerPoint, Anthropic's Claude product for working in PowerPoint, now builds several slides at once. According to the Claude changelog entry that describes the change, the result for the user is that a full deck comes back sooner. The update concerns how many slides are built together when Claude produces a presentation.